An archived memory store in Claude Managed Agents (public beta) is closed to new memory writes but remains partly usable through the API. Its memories, the text files that it holds, can still be read and deleted. Past memory versions, the immutable snapshots recorded on each mutation, can still be redacted. The store as a whole can also be deleted after it has been archived.